Recruiters using a hiring assistant want to hear "the portfolio review is back" while the slower skills-test grading is still underway. The developer has been scraping whatever text appears in responses, and some reports never show up.

During async tool calls on the Claude API, a report followed by a `wait` call is text before a tool call, which some models can return as a `thinking` block that is empty by default. A send-to-user tool, meaning a tool that sends the user a message, suits this case:

- Declare it in `tools` on the first request, the same as the wait tool.
- In the system prompt, tell Claude to use it for reports on running calls and to reply in ordinary text when no call is running.

The Claude Fable 5 prompting guide has a sample tool that isn't specific to that model. The tool makes getting a report more likely, not certain.